**invoice-chase: internal and test accounts in QuickBooks**

The invoice-chase skill in Anthropic's small-business plugin warns that some QuickBooks setups include internal billing accounts or test records in accounts receivable (AR). It gives Claude two steps to take before drafting any reminders. First, filter out customers whose email domain matches the owner's own domain. Second, flag any customer whose name contains "Test," "Internal," or "Demo." The domain match leads to removal from the list, while the name match leads to a flag.